Mei, a platform engineer working in a dev container, never sees the dialog about accepting responsibility for unchecked actions when she opens Claude Code interactively. When she runs `claude agents`, the dialog appears, and she suspects a broken install.

That dialog is the bypass permissions warning, which belongs to `bypassPermissions` mode, and the `skipDangerousModePermissionPrompt` key records that it was accepted. The difference lies in where the key is stored. Interactive Claude Code sessions count it as acceptance when it is set in `.claude/settings.local.json` or in a file passed with `--settings`. `claude agents` doesn't count it in those places.

Mei can check both locations for the key. Whether or not she finds it, the fix is the same: she accepts the warning, which adds the key to `~/.claude/settings.json`, the file where `claude agents` looks for it.